"Nothing you upload will be rejected during the pilot," reads the draft announcement from a city theater company's systems developer. His upload-screening server for Claude is about to run in a watch-only trial, and he wants staff to keep working normally.

That sentence promises more than Inference hooks deliver. The trial state is shadow mode (**Mode** set to **Shadow mode**, **Enforce verdicts** on), in which the AI security server's deny blocks nothing. With **Check files** on, however, a few files are still refused in shadow mode, for example if Anthropic can't read the organization's settings. **Check files** is the beta switch that sends the server a file frame for each file that a file check covers.

A more accurate announcement for this Claude Enterprise organization says that the server's denials won't stop uploads during the pilot, though an occasional file may still be refused.